**Worked example: closing out a shared Claude project**

Mira created a classic project called "Spring Launch" on her company's Claude Team plan. The launch is finished, and she wants to put the project away while limiting who can reach it.

Her first idea is to archive it. Archiving alone would not revoke anything: members, permission levels and project knowledge are all preserved, and unarchiving brings everything back exactly as it was. Access has to be withdrawn in the project's sharing settings, which she can do before or after archiving. She does it before.

The project is currently public. As its creator, Mira can change that at any time. She opens the project, clicks "Share" to the right of its name, clicks "Everyone at [your organization]" under General access and selects "Only people invited". The same control reverses the change if the team needs the project again.

Jon, who has moved to another team, is still listed as a member of the now private project. Removal can be done by a member with "Can edit" permission. In the "Share" menu Mira clicks the role to the right of Jon's name and selects "Remove access", after which he cannot open the project or its content.

Two shared chats remain. One is a summary that gained messages after she shared it, so she opens that chat's "Share" menu and clicks "Update" next to "New messages since last shared". The other should no longer be reachable, so she opens its "Share" menu, clicks the visibility dropdown and changes "Shared" to "Private", which disables the direct link. Then she archives the project.